# How to review a differentiated ELA lesson in four passes

These passes check a tiered lesson against the English language arts (ELA) rules of `k12-lesson-differentiation`, an Anthropic agent skill included with Claude for Teachers. Have the teacher plan and the three student materials (below, at and above level) in front of you.

1. **Confirm the four required elements.** Rule R5, "Required pedagogical infrastructure," says every differentiated lesson must contain a formative check, an anchor activity for early finishers, flexible-grouping language, and per-level misconception or common error notes. All four are mandatory.

2. **Count the embedded scaffolds.** These are supports printed on the tasks, such as organizers, sentence supports and annotation cues. The cap is 1–2 per task. The skill's rationale is that over-scaffolding makes students spend cognitive load on navigating supports instead of on the text or their writing, which it considers just as harmful as under-scaffolding.

3. **Name the new thinking in each above-level extension.** Rule R7's quality test asks what thinking the extension demands that an at-level student isn't already doing. An extension with no nameable new thinking is cosmetic and should not ship. Strike anything that is more of the same, only a notation or vocabulary swap, or a restatement. A single extension is correct when only one meaningful one fits.

4. **Match each remaining extension to a type.** R7 requires at least one of six. They are author's craft analysis (why the author chose something and to what effect), perspective shift, cross-text synthesis with a second text, structural insight (a generalization about genre, structure or author strategy), an open generative task in which the student produces something new, and a forward-standard preview. For the last type, check that a real conceptual element of a higher-grade ELA standard is present, because its vocabulary alone is not enough.